A moving company's service reserves trucks for its agent and clears a job from the to-do list whenever a result for that job shows up in the event stream. One reservation was cleared while the service's code was still working on it.

In a Claude Managed Agents (beta) session with async tools, where the agent makes calls from scripts that it writes, a `user.custom_tool_result` event has three possible authors. The client can send it, the server writes it when it closes a call, and a script can send it.

Timing settles only one case. A result that appears before the service sends its own isn't the service's. If the result appears afterward, the call ID doesn't show who wrote it. When the server closes a call, such as at an interrupt, it ignores the client's result, but the client's code keeps running.